**Q: Is there a Monte Carlo thing for Claude, and where would I find it?**

Yes. Monte Carlo has a listing in the Claude marketplace at claude.com/marketplace/plugins/monte-carlo, where it appears under the short description "Data & AI observability". The page has an "Add to Claude" link, which opens in a new tab, so you can add it from the listing itself. What gets connected is the Monte Carlo MCP server, an integration that exposes a set of named tools to Claude. The listing says this server gives Claude direct access to your data & AI observability platform, and it names 24 tools, from getAlerts to getCurrentTime.